One day and one hour are the two upper limits to remember when planning encryption under your own key on Claude Platform. The day applies at the start: a workspace that is already serving requests may wait that long before a newly attached key takes effect, which is the reason to attach the key ahead of launch. The hour applies at the end: once the key is in effect, requests can keep succeeding that long after you revoke or disable it, and then they fail. Both limits belong to the customer-managed key (CMEK) feature.